**What exactly is a "progress update" on Claude Platform? Is it just Claude's chain of thought with a friendlier name?**

No. Progress updates are not reasoning. They are short notes that Claude writes between tool calls, saying what it found and what it does next, and their audience is the person watching the agent. In a debugging run, one might say that tokens in auth.py last an hour and that Claude is now checking whether session.py refreshes them.

Show them as a status line so that a long task doesn't look stalled. The display setting that reveals them is in beta on the Messages API, works on supported models such as Claude Opus 5.5 and Claude Fable 5.2, and needs the `thinking-display-updates-2026-08-18` beta.